Tools in a toolset are enabled and available to Claude by default in Anthropic's beta Managed Agents API, because the setting that governs this is true when left unspecified. A developer who wants the opposite default for the whole toolset sets `enabled` to false. That optional field sits beside a second optional one, `permission_policy`, in the object that configures defaults for every tool in a toolset: `BetaManagedAgentsAgentToolsetDefaultConfigParams`.

```json
{
  "enabled": false
}
```